**Which part of Cyera's Claude rollout had the widest reach?**

Anthropic's Cyera case study says the broadest effect ran through Snowflake. "Everyone in the company is doing self-service analytics now," said Steve Klementowski, VP of AI at the cybersecurity company, which had roughly 1,500 employees. The shift also changed the work of Cyera's analytics team, which spent less time producing reports and more time improving the data and context that people query against. That access rested on earlier preparation: Cyera's data engineering team had built a semantic layer of 40 documented tables by department, paired with a built-in skill covering company-specific definitions and conventions.